**Reading the verdict on an upload**

Ravi writes an approval step for his Claude Enterprise organization that should announce a new package only after its contents have been checked. His first draft treats an empty verdict as good news.

In the Claude Plugins API, the Plugin object returned by Create Plugin (`POST /v1/organizations/plugins`) has a `content_scan` field describing the scan of the served version. The field is null when that version has not been scanned.

Inside it, `assessment` is the verdict: `pass`, `warn`, `fail` or `unknown`. It is set only when `status` is `completed`, so an empty `assessment` is not a pass. Ravi also avoids waving through every `warn`, because a `warn` can mean a `fail` that was allowed in claude.ai.

The Plugins API is available only to Claude Enterprise organizations without HIPAA readiness enabled.